Trouble with one end customer should not be tangled up with every other customer that a company serves Claude to through Amazon Bedrock. Anthropic can isolate it when it knows who that customer is, which it learns from a user profile held in the company's Anthropic organization. On the AWS side, the profile is linked to a Bedrock project in the company's account that belongs to that customer alone. One project plus one profile per customer is the isolation unit of an Enterprise Frontier Safeguards (EFS) platform.